`applyHostStyleVariables` is an ext-apps function that writes the host's `--color-*`, `--font-*` and `--border-radius-*` tokens onto `:root` in an MCP-app widget. Anthropic's `build-mcp-app` skill takes it from `globalThis.ExtApps` and passes it the variables from the host context object `ctx`. Hex values placed inside `var()` in the widget's CSS act as fallbacks for hosts that don't supply the tokens.

```js
const { App, applyHostStyleVariables } = globalThis.ExtApps;
if (ctx?.styles?.variables) applyHostStyleVariables(ctx.styles.variables);
```

```css
--ink:  var(--color-text-primary,   #0f1111);
```